A week into her job at a logistics company, Anh notices a label on her pull request that mentions a steward. She remembers a command with a similar name in Claude Code, assumes that the two are the same thing, and gets ready to type it so that Claude starts fixing her failing checks.

They are two separate things. PR Steward is an agent that an organization sets up. `/steward` is a Claude Code command that Anh runs in her own session. It skips the review and starts a watch, meaning Claude's ongoing work on her own open pull request.

The label decides what she does first. When a pull request has a PR Steward label, she takes over from PR Steward before starting a watch. After that, she checks out the pull request's branch and types `/steward` at the Claude Code prompt.